The head of customer support at an online retailer asks her security lead a blunt question: if someone takes over the AI agent that handles order queries, what decides how bad it gets?

In Anthropic's "Zero Trust for AI agents" guide, the answer is time: "When compromise occurs, speed determines damage." The guide addresses this with recovery capabilities, which enable rapid restoration to known-good states. Getting back to a trusted state quickly minimizes the window in which compromised agents operate, and it limits the blast radius, meaning how far the damage spreads.

The guide lays out recovery in three tiers that the security lead can work through. Foundation is documented rollback procedures. Enterprise is automated rollback with health checks. Advanced is self-healing systems with automatic remediation. Each tier builds on the one before it.